**The `.message` wrapper (TypeScript Claude Agent SDK)**

`.message` is the field in which the TypeScript Claude Agent SDK places the raw API message on `AssistantMessage` and `UserMessage`. Because of this wrapper, content blocks such as text and tool calls sit at `message.message.content`, and `message.content` is the wrong path.

```typescript
if (message.type === "assistant") {
  for (const block of message.message.content) {
    console.log(block.type);
  }
}
```

The Python SDK differs here, since it reads an `AssistantMessage`'s blocks from `message.content`.